**Every quarter I build a board deck, and I'm always nervous that I've pasted numbers from an old copy of a spreadsheet. Does Rockhopper help with that?**

That is one of the uses Rockhopper names for Rockhopper MCP, its integration in the Claude marketplace. When you are preparing reports or board decks, it lets you pull the latest approved version of a model or metric directly into your draft. Rockhopper says this means "you're never working from a stale copy." The word "approved" matters here, because Rockhopper MCP gives your AI assistant a file's approval status along with its latest version and change history. The file has to be enrolled in your Rockhopper workspace from OneDrive, SharePoint or Google Drive.